**Key cleanup for the Claude Tag BigQuery connector behind VPC Service Controls**

The Claude Tag BigQuery connector calls for key cleanup once it works through a VPC Service Controls ingress rule. Delete the key file that Google Cloud downloaded to your machine when the key was created, and do not create more keys for the service account. With the rule in place, the perimeter does not stop a leaked key for that account. Agent Proxy holds the uploaded key, and Claude never sees it.